**`bedrock-2023-05-31` with the `ant` CLI**

`bedrock-2023-05-31` is the `anthropic_version` value to use when the `ant` CLI calls a Claude model numbered 4.6 or lower, such as Claude Sonnet 4.6 or Claude Haiku 4.5, on Amazon Bedrock's `bedrock-runtime` endpoint. Put the field in a request body that you pass to `ant` on stdin. Without it, the CLI sends its default API version, `2026-10-21`, which those models don't support on Bedrock.